**Questions and answers on running Claude Tag as a Slack analytics agent**

The answers reflect what Anthropic's data team reported in August 2026 about its internal deployment.

*Who can use the agent?*
Anyone at Anthropic can ask it data-related questions in Slack. Claude Tag, then in public beta, is its foundation, and its answers draw on the same governed definitions that analysts use. The team found that reaching accuracy and reaching non-analysts were quite different motions.

*Whose permissions apply to a query?*
Those of a service account, not of the human who asked. The team regards this as correct because Slack users shouldn't each need direct warehouse credentials. It also means there is no per-user row-level security: whatever the service account can read, anyone in the channel can ask about. The team recommends permissioning the account deliberately, as mistakes are easy to make and hard to undo.

*How often should skill files be updated?*
Skill files, the markdown instructions Claude reads, should be refreshed as often as the data models. A renamed column, a corrected metric definition or a deprecated table can arrive several times a day, and the team warns that a stale skill yields an outdated wrong answer delivered with full confidence.

*Why does staleness matter more in Slack?*
A Slack user may see just one or two data points, with no dashboard trend lines or related metrics for a "sniff test." Someone who doesn't look at that data regularly is likely to accept the wrong figure.

*What should be connected after the warehouse?*
The team's pick for highest leverage is a knowledge graph, internal search, or even just well-organized incident and changelog feeds. Claude Tag can also be set up to read and get context from key channels across Slack.